**Do I have to save a remote file locally before uploading it from Java?**

*My document lives at a URL. I assumed the Anthropic Java SDK only uploads from a local path, so I was about to write a temp file.*

No temp file is needed. The SDK's `MultipartField` class, which wraps a file for upload, takes an `InputStream` as its value, and a stream opened from a URL works. This example also sets a filename and a content type, then uploads through `client`, an `AnthropicClient`:

```java
import com.anthropic.core.MultipartField;
import com.anthropic.models.files.FileMetadata;
import com.anthropic.models.files.FileUploadParams;
import java.io.InputStream;
import java.net.URI;

FileUploadParams params = FileUploadParams.builder()
    .file(
        MultipartField.<InputStream>builder()
            .value(URI.create("https://example.com/path/to/file").toURL().openStream())
            .filename("document.pdf")
            .contentType("application/pdf")
            .build()
    )
    .build();

FileMetadata fileMetadata = client.files().upload(params);
```